Oksana's analysts want to work with very long reports in Claude Desktop on third-party (3P), so she turned on the large-window option for a model entry she had named `sonnet`. The analysts still see no 1M context window entry in the model picker.

The setting she used, `supports1m`, takes effect only when the entry's `name` matches the model ID that the picker uses. Her LLM gateway's model discovery returns full model IDs, and `sonnet` is a bare alias, so nothing matches and the 1M entry never appears.

To fix it, Oksana looks at what the gateway's `/v1/models` endpoint returns and copies the exact ID of the model. She then sets `supports1m` on an entry whose `name` is that exact ID rather than the short alias.